MCP connector availability covers Microsoft Foundry, Claude Models on Google Cloud (Anthropic managed), Claude Platform on AWS and the Claude API. The status is identical on all four: beta. The feature lets the Messages API connect to remote Model Context Protocol (MCP) servers directly, so an application on any of these platforms can use it without implementing a separate MCP client.